Tomás, a graduate researcher in neuroscience, asked Claude how AI could help his work and got back plenty of advice. He now needs something short enough to act on, and he switches between a lab computer and his laptop.

The last step of "Come up with starting use cases for AI," a lesson in Claude Academy's AI Fluency for Scientists (beta), covers this. After reading Claude's advice, he sums up his own answer in two lines: what he wants AI to help with, and what he will keep. He saves the lines in the lesson and uses them later in the course to choose experiments. The lesson tells learners to keep a copy in case they sign out or change browsers, so Tomás should store the lines somewhere else too.